The Meltwater MCP server, according to its Claude marketplace listing, supports four kinds of work. Users can search billions of news articles and social posts; retrieve live metrics, trends and sentiment; generate Boolean queries; and manage saved searches. The listing says all of this is done through natural language. An active Meltwater subscription is needed.